Looking up a company policy from a phone works as fully as doing it in a browser or on the desktop. Claude Mobile (iOS and Android), Claude Desktop and the Claude web app all support the organization search project with full functionality, since it follows the same availability as ordinary projects. The feature is enterprise search, shown as "Ask Your Org," and it requires a Team or Enterprise plan.